**I have Python 3.10 and a 1.x release of the Python MCP SDK left over from an older project. Good enough for the "Build an MCP client" tutorial?**

No, both fall short. The Python version of the Model Context Protocol (MCP) client tutorial, docs version 2026-07-28, has four requirements:

- a computer running macOS, Windows, or Linux
- Python 3.11 or higher
- the latest version of `uv`
- the Python MCP SDK at 2.4.0 or higher, which is mandatory

Upgrade Python to at least 3.11 and the SDK to at least 2.4.0 before you start. The tutorial uses `uv` to create the project, make the virtual environment and install the packages, so update that tool as well.